**I tried `Timeout = 42` on `AnthropicClient`, figuring it takes a number of seconds. What's the proper form?**

`Timeout` in the Anthropic C# SDK is given as a `TimeSpan`, the .NET duration type from the `System` namespace, rather than as a plain integer. Build the duration with `TimeSpan.FromSeconds` and assign it when you create the client:

```csharp
using System;
using Anthropic;

AnthropicClient client = new() { Timeout = TimeSpan.FromSeconds(42) };
```

That value takes the place of the SDK's default request timeout for the whole client. The default it replaces isn't a single figure: non-streaming requests to the Claude API get 10 minutes, or less when `MaxTokens` is below 20,000, with 30 seconds as the low end. A single call can also get its own `Timeout` through `WithOptions`.